# Questions from a team adding MCP skills to a host

The answers follow SEP-2640, the MCP Skills Extension (created 2026-04-23, Final), which serves Agent Skills as MCP resources. The proposal is a historical record, and the current MCP specification is authoritative for later changes.

**What should the user see before a skill loads?**
The host SHOULD show the server that the skill originates from and SHOULD offer a way to inspect its content before it reaches model context. Requiring approval first is optional (MAY), and the approval can be per skill or per server.

**If we remember a per-skill approval, what do we store with it?**
Store the entry's `resources` set as it stood when the user approved: each file's `uri` and `digest`. The binding is mandatory. A later entry from `skills/list` or `skills/get` that differs by a rotated, added or removed file cancels the approval, and the user must be asked again before the skill is loaded or executed.

**Do we need a background job that watches for changes?**
No. Moved content cannot get through under the old approval by either route: reading it fails verification, and fetching a fresh entry triggers revocation.

**Should approval trigger a download of the whole skill?**
Local caching of verified content is recommended, but the cache should be populated on demand, as files are read.

**Can a cached file be served without another check?**
Only if the cache is writable by the host alone (not by the model, the scripts or tools it runs, or other users of the machine) and cached files are never modified in place. Failing that, hash the cached bytes with SHA-256 on every access, compare the result with the entry's digest, and treat a mismatch as on a fresh read. Checking a modification time or a stored digest label is not verification.